Material at the back of a long contract often holds the most dangerous terms and is missed when a PDF is read only partway. As a check, any heading that mentions an "Appendix," an "Exhibit" or a "Schedule" should be called out explicitly, with confirmation that it was actually read. The contract-review skill in Anthropic's Small Business plugin gives Claude this instruction in its gotchas reference.